`write` and `edit` calls on memory files succeed locally first in a self-hosted Claude Managed Agents sandbox (beta). The store receives the change only when the worker uploads it, at its next sync or, for an SDK worker, when the session goes idle. Until then the sandbox holds the sole copy of the edit. A worker that is killed, instead of being stopped gracefully, runs no teardown: those unsynced edits are lost, and the memory store directories remain on the filesystem.